**Q: My Server Card says one thing and the running server says another. Which does the MCP Inspector believe, and why is my `extensionsInfo` marked untrusted?**

The Inspector (v2) believes the live connection. A Server Card is advisory, so on any disagreement the live value wins and the difference is shown.

Cards may come from plain HTTP or private hosts, since local and LAN servers are legitimate targets, but `extensionsInfo` has a stricter rule. It is used only when the card arrived over HTTPS from the remote URL's own origin with no cross-origin redirect. Inline catalog entries never qualify. Anything else is displayed as untrusted and never acted on. If the card was reached through a redirect, the Inspector names every origin it passed through, which helps you find the cause.